**First time dealing with server-side fallback on message threads. A backup model answered. What goes into the request I send next, headers included?**

Send a new create request (`"thread": {"type": "create"}`), because a Claude API message thread doesn't store a turn that a fallback model wrote. The request carries:

- the full conversation from your own copy,
- the response that the fallback model wrote,
- your next message,
- the `server-side-fallback-2026-07-01` beta header, kept alongside the `message-threads-2026-08-12` header that threads need.

You then pick one of two versions. The first repeats your earlier request, with `model`, `fallbacks`, and the other parameters unchanged. The second starts a new thread on the fallback model itself. Whichever you choose, check the new response for a refusal, a schema failure, or another fallback before continuing from it.